Questions about IT, legal, and benefits at Anthropic have Slack channels moderated by Claude. For instant answers to virtually any question about the company, a role, or an individual onboarding plan, every employee has access to tools powered by Claude, supplementing the company's live and online teaching. The example Anthropic named in its August 20, 2026 post on Claude Academy was Claude Tag.